To keep the current model, cost, or git branch in view beneath the Claude Code prompt, you give Claude Code a command of your own that renders that line. Nothing shows there out of the box. The command goes in the `statusLine` key, which any settings file accepts.

A status line defined in user, project, or local settings does not always run. If `allowManagedHooksOnly` is on (the managed setting that runs only the hooks an organization deploys), Claude Code runs just the managed `statusLine` value. The same holds when `disableAllHooks` is set somewhere other than managed settings.